Suppose a Go application has two finished tool definitions, `addTool` and `multiplyTool`, both of type `anthropic.ToolParam`, and wants to offer them to Claude. One step remains before the Messages API call. Every definition has to go into a union wrapper, and the slice of wrappers is what `anthropic.MessageNewParams` accepts as `Tools`. The Claude Go SDK calls that wrapper `anthropic.ToolUnionParam`.

```go
tools := []anthropic.ToolUnionParam{
    {OfTool: &addTool},
    {OfTool: &multiplyTool},
}
```